**Bringing sector practice into the draft**

A nonprofit may want its AI policy informed by what works elsewhere: best practices in AI governance, frameworks in common use and issues particular to its sector. Claude can collect that background ahead of drafting if one setting is turned on. The step is optional, unlike supplying the organization's own policy documents, and the setting to enable is web search.